A support engineer at a tutoring company receives three bug reports about its Zoom App, each with a different capitalized code in the log. She needs to know where to start on each.

The Zoom plugin in Anthropic's knowledge-work-plugins repository lists common Zoom Apps SDK error codes from `config()` and API calls, with a fix for each.

`INVALID_PARAMETERS` means the argument format is wrong, so the developer should check the API docs for the correct parameter shape.

`NOT_SUPPORTED` means the API is not available in the current context. The fix starts with checking the running context and `unsupportedApis`; the result of `config()` reports both, as `runningContext` and `unsupportedApis`.

`INTERNAL_ERROR` means a failure inside the SDK itself. The guide advises retrying and checking the Zoom client version.